After a Claude Messages API call returns, you can determine the tier that Anthropic assigned from the response body itself. Look next to the input, output, cache creation and cache read token counts in `usage`, where the `service_tier` field names the tier. A value of `"priority"` stands for Priority Tier, which belongs to the legacy service tiers feature and depends on a commitment that is no longer sold.

```json
{
  "usage": {
    "input_tokens": 1200,
    "cache_creation_input_tokens": 0,
    "cache_read_input_tokens": 0,
    "output_tokens": 300,
    "service_tier": "priority"
  }
}
```